`BetaMessageBatchCanceledResult` and `BetaMessageBatchExpiredResult` are the two Message Batch result variants in the Claude API that give the reason a request was not processed. The first has `type: "canceled"` and the second has `type: "expired"`. Each contains the `type` field alone, with neither a `message` nor an `error`. Both indicate that processing of the request was not attempted.

```json
{"custom_id": "request-3", "result": {"type": "canceled"}}
{"custom_id": "request-4", "result": {"type": "expired"}}
```